A pull request for a climbing gym's class booking agent adds a cleanup step. Before each tool result goes back to the Messages API, it deletes the reasoning from the previous response, on the theory that members never see it.

The reviewer should reject that step. With interleaved thinking, which is thinking between tool calls, responses from a model such as Claude Opus 5.6 can carry thinking blocks anywhere in the loop. Each response must return whole, thinking blocks included, as the assistant message ahead of the next `tool_result`. Dropping one also affects caching: more thinking blocks sit between tool results, so removing one invalidates more of the cache.

In Python, with `response` as the last reply and `result` as the tool's output:

```python
messages.append({"role": "assistant", "content": response.content})
messages.append({
    "role": "user",
    "content": [{
        "type": "tool_result",
        "tool_use_id": tool_use_id,
        "content": result,
    }],
})
```